**Can I keep an API token out of claude.ai when I run my own Agent Proxy?**

*We run the self-hosted Agent Proxy for Claude Code. Does the real token have to be pasted into claude.ai, or can it stay on our machine?*

It can stay on the proxy's side. The self-hosted Agent Proxy supports secret references, an optional way to keep a credential's value with the proxy rather than in claude.ai. The credential you save in claude.ai holds only the text `secret:<id>`. That id names an entry in the proxy's secrets file, and the entry names the source of the value. The proxy reads the real value from that source. For an entry with the id `example-api-token`, claude.ai stores `secret:example-api-token` in place of the token.